Marta, a freelance web developer, ran a Claude Code plugin command that cloned a repository from GitHub, and a line she hadn't expected appeared: `SSH not configured, cloning via HTTPS`. She wondered whether she had to set something up before going on.

What to do with this Claude Code notice depends on how the command ended. Marta's command succeeded, so she can ignore the line entirely.

Her colleague Ivo saw the same notice while pulling a plugin from his company's private repository, and his command failed. In that case there is work to do: set up a git credential helper that stores a token for `https://github.com`. A credential helper is the git setting that keeps credentials so git can supply them when it connects. The helper is the fix for a failed command on a private repository, while a successful command needs no change.